A research software engineer is writing an onboarding note for her team and wants to list every action Claude can call when it works with their histology slides through the Strand AI connector, which predicts spatial proteomics from H&E slides.

The connector provides ten tools:

```
cancel_job
download_results
get_job
get_sample
list_markers
list_samples
segment_sample
submit_job
update_sample
upload_sample
```

For her note, the names fall into natural groups. Five concern samples: `upload_sample`, `list_samples`, `get_sample`, `update_sample` and `segment_sample`. Three concern jobs: `submit_job`, `get_job` and `cancel_job`. The remaining two are `list_markers` and `download_results`. Together they match the workflow Strand AI describes, from uploading a de-identified slide through running inference to downloading OME-Zarr or OME-TIFF results. Her note should also say that the connector is for research use only.